The price of measuring a Claude API change is worked out from the restrictions the developer picks. Someone who chooses p99, the slowest 1 request in 100, needs many tasks for a reliable measurement. So the question "may these billed runs go ahead?" waits until the restriction answers have come back, carries a price based on them, and is the last thing in the turn. `/claude-api latency-optimize` follows this sequence. Printing the question earlier, in front of the `AskUserQuestion` call that collects those restrictions, would leave it without any reply.